**Third run in a row with 503s from the Compliance API local session endpoints. Where do I check for an outage, and what would Anthropic want from me?**

Service-wide incidents are posted at status.anthropic.com. Separately, any local session 503 condition (local sessions run on users' machines) that recurs across runs should go to your Anthropic representative, along with the `request-id` response header from a failed call. That covers the index, captured content, retention overrides, and tags messages.

Check one exception first. If the recurring message is "Captured content is temporarily unavailable" on the messages endpoint and the organization uses a customer-managed encryption key, look at the key's status in your key management service. Escalate that case only if the error continues while the key is usable.